Section, an AI workforce transformation company, puts Claude to three uses in what it offers clients, according to Anthropic's customer case study. Claude informs and helps develop Section's AI upskilling programs. It supports the advice that Section gives clients on AI transformation. It also powers ProfAI, the AI coach that was new when the case study was written.